The settings screen of a brewery's taproom chatbot has two fields for each model, labeled "short name" and "dated name." For Claude Haiku 4.5 on the Claude API, both are filled: `claude-haiku-4-5` and `claude-haiku-4-5-20251001`. The developer adding Claude Haiku 5.5 cannot find anything for the second field, and the form will not save while it is blank.

Nothing is missing. Claude Haiku 5.5 has one fixed model ID on the Claude API, `claude-haiku-5-5`. It has no date suffix, and no separate alias exists beside it. The two-name pattern belongs to Claude Haiku 4.5, where either string identifies the model. The form needs to allow a single value, and requests that used either older string now send this one:

```json
{
  "model": "claude-haiku-5-5",
  "max_tokens": 16000,
  "messages": [{ "role": "user", "content": "Which stouts are on tap?" }]
}
```